**Delegating tasks to Claude from a Slack channel**

A team whose work runs in Slack can hand tasks to Claude without leaving the channel. A member mentions @Claude, passes along the task, and turns to something else in the meantime. The channels where Claude is present are what it draws on to build context. The product behind this is Claude Tag, a beta offered on Anthropic's Team and Enterprise plans.